`tool_choice` types `any` and `tool`, the two forms of forced tool use, are not accepted by Claude Opus 5.5 (`claude-opus-5-5`). A request that uses either type returns a 400 error. Claude Fable 5.1 has the same restriction. On Claude Opus 5.5, set the `tool_choice` type to `auto` and combine it with strict tool use.